**If I skip the lessons question at close, will Claude draft something from the file for me?**

It is told not to. The matter-close skill in the litigation-legal plugin of Anthropic's claude-for-legal repository instructs Claude not to summarize lessons that the user didn't state. The lessons section is a retrospective of two or three sentences on what the team got right, what it misjudged, and anything the intake should have flagged earlier. If you skip it, the skill's direction is to "leave it empty rather than invent." The skill describes lessons as the part that future counsel will reread, so if you want anything recorded there, you need to supply it yourself during the close.